**Phished Owner: audit the tunnels now, or deal with the account?**

*One of our Claude Enterprise Owners entered his password on a fake login page. My instinct is to jump straight into our MCP tunnels and look for anything planted. Reasonable?*

Reverse the order. When an Owner's account could be compromised, securing that account comes first. The tunnel check starts only after that's done.

Once the account is secure, check each active MCP tunnel, not just the one that you're most worried about. For every tunnel, the engineer who runs the stack lists the certificate authorities (CAs) that should be there, and an Owner (Owner or Primary Owner role) compares that list with **Certificates** on the tunnel's page and checks each token.